**Reading plan usage from a headless `/usage` run**

When a headless session in the TypeScript Claude Agent SDK runs `/usage`, the session totals, extra usage and the server's usage rows for the plan are available beside the assistant's reply. They are found in the assistant message's `usage_report` field (type `SDKUsageReport`), which version 0.3.273 added. As of 0.3.277, a failing usage fetch means the report has no usage rows, since only a live server reply supplies them. The rows that do appear always include both `is_active` and `severity`.